**Question:** Which Claude web tool versions take `response_inclusion`?

**Answer:** Two of them: `web_search_20260318` and `web_fetch_20260318`, both in the beta Messages API (POST `/v1/messages`). The field is optional, and its value is either `"full"` or `"excluded"`.

```json
[
  {"type": "web_search_20260318", "name": "web_search", "response_inclusion": "excluded"},
  {"type": "web_fetch_20260318", "name": "web_fetch", "response_inclusion": "full"}
]
```

The earlier versions have no such field. That covers `web_search_20250305` and `web_search_20260209` for search, and `web_fetch_20250910`, `web_fetch_20260209` and `web_fetch_20260309` for fetch. If your tool definition uses one of those, change its `type` to the matching `20260318` version before adding `response_inclusion`.